Halfway through an event-planning run, Ingrid's lead agent learns that the venue has moved and tells a worker to switch cities. The note arrives while the worker is writing up, and her home-made loop ends the worker without showing it. The agent loop in the Claude Cookbook recipe "Multi-agent teams under latency pressure and budgets" (Python, Messages API) closes this gap. Agents exchange notes with the client-side `send_message` tool through an in-memory hub that keeps one inbox per agent. When a helper finishes, its final text is posted to the lead's inbox, but before that the helper reads any message that reached it while it worked, so a redirect from the lead is not lost. The check has to come before the finish, because the hub delivers only to "active" or "waiting" agents and a finished agent reads nothing.